Google auth token exchange in Claude Desktop on third-party (3P) runs through `accounts.google.com`, `iamcredentials.googleapis.com`, `oauth2.googleapis.com`, and `sts.googleapis.com`, so a firewall must allow them for both Google providers. One of those providers is Google Cloud's Agent Platform. The other sends inference and model list requests to `claude.googleapis.com` and relies on the auth hosts even when the exchange comes from a helper script running `gcloud`; it's called Google Cloud (Anthropic managed).